**Side by side: where the data goes in traditional and programmatic tool use**

Tool results have to land somewhere. In traditional tool use on the Claude API, each call takes a round trip through the model. Programmatic tool calling instead has Claude write code that calls the tools from a code execution container, which lowers latency in multi-tool workflows and lowers token use, since data can be filtered or processed before it reaches the context window. It needs the code execution tool at version `code_execution_20260120` or later and a supported model such as claude-opus-5-6.

A budget compliance check on 20 employees shows the gap:

| | Traditional tool use | Programmatic tool calling |
|---|---|---|
| Lookups | 20 separate model round trips | One script performs all 20 |
| What enters context | Thousands of expense line items | Only the employees over their limits |
| Size to reason over | Hundreds of kilobytes | A few lines |

The right column is small because intermediate tool results are never loaded into Claude's context window. The script holds the expense data while it works, and Claude receives the final output once all code execution completes.

Three kinds of work gain the most from this arrangement:

- **Large data processing.** Tool results are filtered or aggregated in code before Claude sees them, as with the expense lines.
- **Multistep workflows.** Tools are called serially or in a loop, and Claude is not sampled between calls, which saves tokens and latency.
- **Conditional logic.** Decisions are made from intermediate results, such as comparing each employee's total with a limit.